Tomás, a mobile developer, gets a message from IT: the company has taken its organization out of the managed settings for Claude Code, which it had kept beside the Enterprise Admin Console, and everyone has one thing left to do. His terminal still holds the old sign-in to the organization, and he wonders how to clear it.

The last step of the removal is a single command that each developer runs in their terminal:

```bash
claude auth logout
```

This removes the leftover sign-in. It also removes the developer's other Claude Code logins, so any other login that Tomás has in Claude Code is cleared along with the organization's.

Administrators ask for this step after they have removed the organization's ID and `enforceAnthropicSignIn` (if it was set) from the managed settings and have dealt with `parentSettingsBehavior`.